The OBF ("on behalf of") token used by a Zoom Meeting SDK bot comes with a restriction that the Zoom plugin's Linux Meeting SDK bot guide marks as CRITICAL. The bot cannot join until the owner, meaning the user whose OBF token it is using, is present in the meeting. The guide names this restriction as the reason retry logic is essential for joining.